Claude Opus 5.5, Claude Sonnet 5.5 and Claude Sonnet 5.6 share one trait when a running conversation moves from them to Claude Opus 5.6: the thinking blocks they produced before the switch fall under the prefix check, which tests that preceding `system`, `tools` and messages are unchanged. They differ beforehand. Claude Sonnet 5.6 already has the append-only rule, and earlier turns must stay unchanged across the model switch as well. On Claude Opus 5.5 and Claude Sonnet 5.5, a request with edited history might return no error.